The maintainer of an open-source desktop e-book organizer wants "find books like this one" to work on each user's own computer, without every user signing up for a hosted service. A chat feature already calls the Claude API, but the similarity matching should run locally.

Similarity matching needs text embeddings, numerical representations of text, and Anthropic does not offer an embedding model. Voyage AI by MongoDB has one built for self-hosting: `voyage-4-nano`, an open-weight model under the Apache 2.0 license. The maintainer downloads it from Hugging Face at `https://huggingface.co/voyageai/voyage-4-nano` and runs it directly.

The model is not available through the Atlas Embedding and Reranking API, so there is no hosted fallback under that name. It has a 32,000-token context length and defaults to 2048 dimensions, with 256, 512, and 1024 also supported.